The agent-development skill in the plugin-dev toolkit sets out a nine-step workflow for creating an agent, an autonomous subprocess, in a Claude Code plugin:

1. Define the agent's purpose and triggering conditions.
2. Choose AI-assisted or manual creation.
3. Create the `agents/agent-name.md` file.
4. Write frontmatter with all required fields.
5. Write the system prompt following best practices.
6. Name 2-4 trigger scenarios in the description as prose, and detail them in a "When to invoke" body section.
7. Validate with `scripts/validate-agent.sh`.
8. Test triggering with real scenarios.
9. Document the agent in the plugin README.